**Why an unattended round may halt**

An eval hill-climbing session for a Claude-powered app can pause after a patch is applied, even though earlier rounds ran without supervision. One cause is the location of the edit: the patch modified a file that appears in `_state.json.harness_paths`, the path list kept in the loop's state file. The right response is to put the diff in front of the user and hold until they agree. In `/claude-api hillclimb`, the next run stops at this point for `--approve-harness`.